**Model aliases `sonnet` and `opus` as a fix in Claude Code**

`sonnet` and `opus` are model aliases that Claude Code accepts in place of a full versioned model ID. On the Anthropic API, switching to an alias is a fix for "There's an issue with the selected model", the error for an unrecognized or inaccessible model name. An alias resolves to a default model, and that default can change over time. The advice differs on a third-party provider, where you pin a current model version.